Revenue forecasts in a parking garage assistant come from code that Claude runs, while live occupancy comes from a function on the company's own server. The developer wonders which of the two she has to service by hand.

Only her own function, known as a client tool, needs handling. For the code execution tool, the Claude API runs every command server-side and feeds the output back to Claude within the same request. Her app neither executes that code nor sends `tool_result` blocks for it, so a forecast-only turn needs no tool loop.

One exception applies. When Claude calls a client tool alongside code execution, the response contains the code execution call but not its result. She should run the occupancy lookup and send back its `tool_result` block. The missing code execution result then shows up in a later response, so her parser shouldn't treat its absence as a failure.